Genspark, the AI workspace company, surpassed $250 million in annual recurring revenue after it pivoted to the Super Agent in early 2025, according to Anthropic's Genspark customer story. The Super Agent is the part of the product that uses Claude to coordinate more than 150 specialized tools. The same story gives a second figure when it discusses outcomes: it says the Super Agent helped Genspark grow past $200 million in annualized revenue.